With a launch two days away, the team behind a wedding planning app wants to swap its itinerary writer from Claude Opus 4.5 to Claude Opus 5.6 straight in the live configuration. The change looks like one string, and there is a staging copy that nobody has used in months.

Use the staging copy first. From any starting model, test in a development environment before you switch production traffic to Claude Opus 5.6. Changing only the model ID can make working Messages API requests return a 400 error. Compared with Claude Opus 4.5, Claude Opus 5.6 keeps thinking always on and rejects thinking budgets, sampling parameters and prefill. Claude can list the breakages without touching the code:

```text
/claude-api list what breaks moving to claude-opus-5-6. Don’t edit code.
```